`@tool`, the MCP tool decorator in Claude's Python Agent SDK, accepts a TypedDict class as its third argument, after the name and description. Because `hours` is `NotRequired` here, the function reads it with `args.get` and a fallback of 12, then returns a dict with a `content` list. The imports shown are for Python 3.11 and later; on 3.10, `TypedDict` and `NotRequired` come from `typing_extensions`.

```python
from typing import Annotated, Any, NotRequired, TypedDict
from claude_agent_sdk import tool


class ForecastArgs(TypedDict):
    latitude: Annotated[float, "Latitude coordinate"]
    hours: NotRequired[Annotated[int, "How many hours of forecast to return"]]


@tool("get_forecast", "Get the hourly forecast for a location", ForecastArgs)
async def get_forecast(args: dict[str, Any]) -> dict[str, Any]:
    hours = args.get("hours", 12)
    return {"content": [{"type": "text", "text": f"{hours}-hour forecast for {args['latitude']}"}]}
```